**Quick check: when I attach a resource to a Managed Agents session, must I still say what type it is? We use PHP and Ruby.**

Not in the SDK versions for Claude API version 2026-10-21. In PHP, the `type` argument of the beta method `$client->beta->sessions->resources->add()` defaults to `'file'`, so you can drop it. If you keep it, pass the string, because the enum case is no longer accepted. `withType()` on the classes that lost a one-value enum is likewise string-only now.

In Ruby SDK v2, the `type:` keyword of `client.beta.sessions.resources.add` has a default and can be left out too. These defaults don't extend to requests written as PHP arrays or Ruby hashes, which still need `type`.